**Login finishes in the browser, but Claude Desktop refuses the callback because of its referrer. How do I find the right hostname and allow it?**

Look in the app log. When Claude Desktop on 3P (third-party deployments) rejects a sign-in callback over its referrer, the log names the host that was rejected. Copy that hostname into `additionalRedirectReferrerHosts` in the `inferenceGatewayOidc` object.

This attribute is a string of space-separated hostnames that the app accepts as the callback's referrer in addition to the authorization URL's host:

```json
"additionalRedirectReferrerHosts": "sso.example.com login.example.com"
```

The authorization URL's own host does not need to be listed. `inferenceGatewayOidc` is deprecated in favor of `inferenceIdpOidc`, but the key keeps working and no end date has been set.